**The `TeammateIdle` and `TaskCompleted` hook events**

`TeammateIdle` and `TaskCompleted` are hook events in Claude Code, both added in version 2.1.33 on February 6, 2026. They were introduced for multi-agent workflows. The release came one day after 2.1.32, which had added agent teams for multi-agent collaboration as a token-intensive research preview requiring `CLAUDE_CODE_EXPERIMENTAL_AGENT_TEAMS=1`.